# Design note: what the activity feed shows about plugin archive downloads

**Context.** An internal tool for a Claude Enterprise organization calls Anthropic's Plugins API at `GET /v1/organizations/plugins/{plugin_id}/versions/{version}/content`, which returns one plugin version's `.zip` archive exactly as stored. The team asked whether the Compliance API activity feed can serve as the tool's list of past downloads.

**Reach of the tool's key.** A key with `read:plugins`, `read:org_audit` or `read:compliance_org_data` (the last is accepted only while the Compliance API is enabled) can download the files of plugins in members' personal marketplaces. Files that claude.ai's admin settings do not show are included, so the admin view understates what the tool can fetch.

**What the feed can record.** A download from a member's personal plugin marketplace can appear as a `claude_plugin_archive_accessed` event. The event identifies four things: the key, the plugin, the version and the member.

**Where the feed has gaps.**

- The event is recorded only while activity events are captured for the plugin's organization.
- A record is not guaranteed even while capture is on.
- Serving does not depend on recording: the files are delivered whether or not the download is recorded.
- Organization-owned plugins are outside this mechanism, and their downloads are not recorded.

**Decision.** The feed is not a complete download history. A missing `claude_plugin_archive_accessed` event does not prove that a personal plugin was never fetched, and organization-owned downloads leave no event at all. The tool will write its own line for each plugin ID and version ID that it requests.